**Four mistaken assumptions about maintaining EFS infrastructure**

Operators of Enterprise Frontier Safeguards (EFS, beta) on Claude Models on Google Cloud (Google managed) look after a Cloud Storage bucket for retained prompts and responses, an encryption key, and the Terraform that sets up the bucket. Each assumption below leads them wrong.

**"A bucket swap starts in Terraform."** It starts with Safety Cases, the items raised when automated review finds possible misuse. Respond to every case still open on the bucket and wait for them to close before doing anything else.

**"I can reuse the existing module block."** The replacement bucket gets a second module block and output in `main.tf`, both under new names. After running the Terraform commands again, you set up the new bucket's notifications, sign in as an admin and save the new bucket. The old bucket must keep working until it expires.

**"A replaced key can be switched off right away."** To replace the key, create another one and save it the same way you save a new bucket. The earlier key has to remain working until it expires, because Anthropic needs it for data that is already stored.

**"The perimeter team will have to guess which identities EFS uses."** A VPC Service Controls perimeter must allow the EFS service accounts, and their names are written down. Look in `cms-setup/accounts.tf` in the EFS Terraform module, or read them from the commands that link a project and the commands that give access to your key.